Every night, a script written by Tunde, an engineer at an online retailer, flags access groups that have no roles attached. One morning it flags a group he knows has roles, and the value it received was `null`.

His script reads the `anthropic_beta_rbac_groups` data source from the Anthropic Terraform provider (public beta), which lists RBAC (role-based access control) Groups. Each entry's `role_ids` attribute is a list of strings holding the RBAC Role IDs attached to the group. A `null` value there does not say the group has no roles. It means role data was temporarily unavailable.

The fix is to treat `null` separately from an empty list. When `role_ids` is `null`, Tunde's script should retry the read, since a retry is how to distinguish unavailable data from a list that is really empty.